# Where a Claude Code setting lives

Claude Code reads its configuration keys from settings files, and its settings reference has an entry for each key it reads. A key's *scope* names the files that key can go in.

| Scope | Location |
| :- | :- |
| `User` | `~/.claude/settings.json` |
| `Project` | `.claude/settings.json` |
| `Local` | `.claude/settings.local.json` |
| `Managed` | What your organization deploys |
| `Any file` | All four of the above |
| `Global config` | `~/.claude.json` |

The last row is different in kind. A short group of keys is kept in `~/.claude.json` instead of a settings file, and `Any file` does not include that location. Two IDE keys belong to this group. `autoConnectIde` makes Claude Code connect automatically to a running VS Code or JetBrains IDE when you work from an external terminal. `autoInstallIdeExtension` lets the `/ide` command install the IDE extension from an external terminal. Because the paths look alike, check whether you have opened `~/.claude.json` or `~/.claude/settings.json` before adding either key.

One further scope, `Host only`, has no row in the table because it is defined by how the value is delivered. A `Host only` key takes effect through just three routes:

1. the `--settings` flag,
2. the Agent SDK's `settings` option,
3. the SDK's `applyFlagSettings()` method.

Looking up the scope therefore comes first when you add a key: it tells you whether to edit a user, project or local file, ask whoever deploys managed settings, edit `~/.claude.json`, or pass the value by flag or SDK.